A financial dashboard that conveys key trends and informs decision making was one outcome Anthropic described in October 2024, produced from monthly financial data uploaded by a finance team. Another was finding areas for better resource utilization in performance logs that engineers uploaded from various servers. Anthropic gave both as example uses of a Claude.ai feature for running JavaScript that built on Claude 3.5 Sonnet's skills: the analysis tool.